One afternoon's test leaves the developer of a trivia-question checker with a narrow result: the higher reasoning depth passed one more task than the lower one, and the mean costs were a few cents apart. He is about to declare the higher setting the winner.

A single run cannot support that call. In an effort sweep on the Claude API, where identical requests are replayed at different values of `output_config.effort`, differences of a task or two in pass rate, or of cents in mean cost, are within noise on single runs.

The remedy is repeat trials at the settings in contention. He should rerun those two effort levels with the same sample and the same model, each level in its own session. Since the extra runs are billed, the proposal to repeat them should come with their cost.